**`id` in `anthropic_skills` items**

`id` is a read-only String attribute on each entry of the `items` list that the `anthropic_skills` data source returns in the Anthropic Terraform provider (`anthropics/anthropic`, public beta). It is the unique identifier for the skill. One warning comes with it: the format and length of IDs may change over time. A configuration that expects a fixed pattern or a fixed number of characters relies on something that may not hold.

```hcl
data "anthropic_skills" "all" {}

output "skill_ids" {
  value = data.anthropic_skills.all.items[*].id
}
```